A skill, as Anthropic defines it for the Agent Skills open standard, is a folder containing a file named `SKILL.md` that teaches an agent a task. The folder also holds any scripts or reference material that the agent needs. Anthropic gave this description on Oct 22, 2026, when it announced that it had donated Agent Skills to the Agentic AI Foundation.